**Q: What do I get back when I run `/privacy-legal:use-case-triage`?**

The skill, from the privacy-legal plugin in Anthropic's claude-for-legal repository, gives Claude an output template. It opens with a one-sentence bottom line, restates the processing activity as Claude understands it, and assigns a classification. Three status lines follow:

```
**CLASSIFICATION:** [PROCEED / PIA REQUIRED / DPIA MANDATORY / STOP]

**House trigger met?** [Yes / No]
**GDPR mandatory DPIA trigger?** [Yes — [trigger] / No / N/A (GDPR not in footprint)]
**Privacy policy conflict?** [None / Yes — [specific conflict]]
```

A PIA is a privacy impact assessment and a DPIA is a data protection impact assessment. The house trigger is your team's own configured criteria for requiring a PIA. The GDPR line reads N/A when GDPR is not in your configured regulatory footprint.